**`thread` and async calls that run for minutes**

`thread` is the request field that turns on message threads, a Claude Messages API beta (header `message-threads-2026-08-12`) that keeps a conversation server-side for a short time. A thread expires 5 minutes after its last request, so an async tool call lasting minutes can outlive it. The request sending that call's late result, its output delivered afterward, then returns a 404 and you replay, resending the whole conversation. When most of a conversation's late results would meet that fate, leave `thread` out and send the conversation in full on each request.